Claude Sonnet 5.6 and Claude Opus 5.6 belong to the group of models for which the Claude API applies preserved thinking's prefix check on every account. Claude Fable 5.2 and Claude Mythos 5.2 are in that group as well. The check asks whether the conversation preceding a replayed `thinking` block is still what it was when the block was produced. One caveat applies: for the two 5.6 models, this behavior is documented but has not yet been observed directly.